To separate what must ship now from what can follow and what only needs room in the design, a PRD written with Anthropic's product-management plugin uses three priority labels. Anything the feature cannot launch without is P0, or Must-Have, the minimum viable version. Significant improvements that the core use case can do without, often delivered as fast follow-ups, are P1, or Nice-to-Have. Items excluded from v1 but recorded so the architecture does not accidentally block them are P2, or Future Considerations. This scheme comes from the plugin's write-spec skill in the anthropics/knowledge-work-plugins repository.